A team reviewing a Bengali-language prompt for Claude can ask three questions. Does the prompt say which languages come in and go out? Is the text written in Bengali script and not transliterated? Has the audience's cultural and regional background been taken into account? Those checks correspond to Anthropic's best practices for multilingual content: clear language context, native scripts and cultural context. Following the general prompt engineering overview afterward raises quality further.